**What should I alert on for Managed Agents sessions in production, and what do I do with old ones?**

Use webhooks to raise an alert on three occasions in Claude Managed Agents (beta): when a session goes idle, when it reaches its budget (the cost cap set with `budget`), and when it terminates. For an idle session, also check why it went idle.

Retention takes two habits. Store the events you want to keep in your own logs, and delete the sessions you no longer need. Deletion is up to you because sessions are stateful resources, and their transcripts persist until you delete them.